For local development, SingleStore Free can be run in Docker, and a Claude Code user can ask for an explanation of how to do it. The official SingleStore plugin for Claude Code, which SingleStore made, has a slash command for that purpose. Among the plugin's four commands, the one that gives this explanation is:

```
/singlestore-local
```